Explicit breakpoints give a developer more control over Claude prompt caching than the single top-level setting does. To set one, the developer writes `cache_control` on a specific content block of a Messages API request, and the cached prefix runs up to and including that block:

```json
{
  "type": "text",
  "text": "You are a helpful assistant.",
  "cache_control": { "type": "ephemeral" }
}
```

This form suits two needs. The first is a prompt made of sections that change at different frequencies. The second is any case where the developer must decide precisely which content is cached.